**Does Anthropic's data plugin give Claude any kind of routine for when a SQL query fails?**

Yes. The Data Analyst plugin in the anthropics/knowledge-work-plugins repository includes a skill called `sql-queries`, and it gives Claude a six-item checklist for failed queries:

1. Syntax errors
2. Column not found
3. Type mismatches
4. Division by zero
5. Ambiguous columns
6. GROUP BY errors

Each item comes with a remedy. Claude checks for dialect-specific syntax, verifies column names against the schema, casts explicitly when types differ, guards denominators with `NULLIF(denominator, 0)` or a dialect's safe division, qualifies columns with a table alias in JOINs, and makes sure non-aggregated columns appear in GROUP BY.